A scriptwriting tool has a switch in its model router that keeps traffic away from Claude Fable 5, added when the team could not reach that model. Nobody has revisited the switch, and the developer now asks whether the detour is still needed.

Anthropic restored access to Claude Fable 5 (`claude-fable-5`) and Claude Mythos 5 (`claude-mythos-5`) on July 1, 2026, and published a statement with more information at https://www.anthropic.com/news/redeploying-fable-5. A block based on the earlier loss of access is out of date after that day.

The two models have different audiences. At their launch on June 9, 2026, Claude Fable 5 was open to all customers, while Claude Mythos 5 was for Project Glasswing participants. For the scriptwriting tool, the practical step is to turn off the switch, send a test request to `claude-fable-5`, and restore its normal routing.